Version one of a museum's visitor chatbot gave Claude almost no background, so answers were vague. Version two was a rigid script that stumbled whenever someone asked something unexpected, like whether strollers fit in the elevator. The developer also can't tell which paragraph of the script causes which problem.

A customer support prompt for Claude needs both qualities: enough direction and context to respond appropriately, and enough flexibility to handle a wide range of inquiries. The practical way to build one is to break the complex prompt into subsections and write one part at a time. For each task, such as greeting and general guidance, ticket information or staying on topic, the developer works step by step through what Claude needs to do it well. Debugging gets easier too, since an individual part can be adjusted quickly.